A technology journalist writing a history of the Model Context Protocol (MCP) is fact-checking titles. His draft calls Justin Spahr-Summers a current leader of the project, and he wants to confirm that before publishing.

MCP lists Justin Spahr-Summers under Emeritus, as co-inventor of MCP and Lead Maintainer Emeritus. He is not among the current Lead Maintainers, the project's final decision makers, who are David Soria Parra and Den Delimarsky.

Three more people appear under Emeritus, each as Core Maintainer Emeritus: Basil Hosmer, Che Liu and Nick Aldridge. Core Maintainers are the group that drives MCP's overall direction, and these three are not on its current roster. The journalist corrects the line to describe Spahr-Summers as co-inventor and Lead Maintainer Emeritus.